A dashboard that counts only failed API requests in Claude Code's OpenTelemetry data won't show refusals. When the API ends a response with `stop_reason: "refusal"`, the response stream itself succeeded and no HTTP error occurred, so Claude Code doesn't log `claude_code.api_error` for it. To track those responses, query the separate event that Claude Code logs for them: `claude_code.api_refusal`, with `event.name` equal to `"api_refusal"`.